A support lead at a software company hears that the document assistant scores well on average. She wants to open a spreadsheet and see exactly which customer questions it gets wrong.

The Claude Cookbook's retrieval augmented generation (RAG) guide from July 2024 produces such a file at Level 3, the stage that re-ranks search results with Claude. Its Python code builds a pandas DataFrame with one row per question:

```python
df = pd.DataFrame(
    {
        "question": [item["question"] for item in eval_data],
        "retrieval_precision": precisions,
        "retrieval_recall": recalls,
        "retrieval_mrr": mrrs,
        "e2e_correct": e2e_results,
    }
)
df.to_csv("evaluation/csvs/evaluation_results_detailed_level_three.csv", index=False)
```

Three of the five columns describe the search step: precision, recall and MRR (mean reciprocal rank). They come from the guide's `evaluate_retrieval` function. The `e2e_correct` column holds the end-to-end result from `evaluate_end_to_end`. She can filter the CSV on `e2e_correct` and check the retrieval columns for each failed question.